# Reference: what the clear confirmation tells you

Clearing removes an attestation, the value saved on a control, from the Security posture page in claude.ai. Any member who can attest on the page can do it. Open the control's details and find **Clear attestation** in the actions menu at the end of the attestation's line. On some attestations a trash-icon button replaces that menu, for example on one that has ended on an automatic or information-only control.

The page then asks for confirmation. After a comment-related refusal, the text takes one of three forms.

**The organization cannot see the comment.** The confirmation is silent about the comment. That silence is not a sign of safety. Clearing ends this refusal, but the hidden comment is deleted irreversibly and an attestation that is still in effect ends. Speak to the Anthropic account team before confirming.

**A comment could not be loaded.** One sentence is added: "Clearing also deletes any comment that couldn't be loaded." An accepted risk on an automatic or information-only control gets the word "reason" instead.

**The control's check passes.** This form overrides the other two, whichever refusal message came earlier. It applies when all of these are true:

- The attestation's value is Accepted risk or Failed.
- The control is automatic.
- A note says that the attestation is not in effect because the control's check passes.

Here the confirmation states that any comment saved with the attestation will be deleted and that clearing cannot be undone. For an accepted risk, it says "reason" in place of "comment." The sentence about a comment that could not be loaded is left out.